**What happens to stored credentials when self-hosted Claude Managed Agents runs on PostgreSQL with no encryption key at all?**

They are written to the database in plain text. The server doesn't start that way by default: without `CMA_STORE__CREDENTIALS_ENCRYPTION_KEY`, it starts only if `store.allow_unencrypted_credentials` is `true`, and the default is `false`.

Four situations need the key even with that setting on:

- The database has had a key at any point.
- The deployment uses Docker Compose.
- `git.allowed_hostnames` is set.
- You store OAuth credentials without a secret manager.

Kubernetes has one more rule. The Secret that holds your server's keys must contain a `CMA_STORE__CREDENTIALS_ENCRYPTION_KEY` entry, even if that entry is empty.